During a refactor of a moving-day checklist app, a list of request headers was trimmed. Afterwards, Claude API calls began failing with a 400 `invalid_request_error` whose message ends in:

```text
block_binding: Extra inputs are not permitted
```

The request body still includes `thinking.block_binding`, the field whose `prefix_mismatch_behavior` setting lets a conversation continue after a thinking block fails the prefix check. That field depends on the `thinking-binding-controls-2026-08-01` beta header, and sending it without the header produces this error.

There are three ways to resolve it: add the header, turn thinking on, or remove the field. The checklist app still has conversations that rely on `"drop_block"`, so the developer restores the header. An app with no use for the setting could delete `block_binding` instead. On Claude Sonnet 5.5 and Claude Haiku 5.5, `block_binding` works only with `thinking: {"type": "adaptive"}`.